Months after his first import, a controller at a payments startup prepares a fresh wallet list for Tres Finance. Several wallets on it were added the first time around. He asks whether he must comb through the file and strip those out.

He can leave them in. The tres-wallets-upload skill, from the TRES Finance plugin for Claude Code, treats a wallet that already exists in Tres as a warning, shown in yellow with a ⚠️ mark. It tells Claude to proceed, because the API will update the existing wallet.

Errors are handled more strictly: a row with an invalid address format must be fixed or removed before upload. A yellow row carries no such requirement, though the controller should read it as notice that the existing wallet will be updated. For batches of more than 200 wallets, the skill skips the existing-wallet API check.